# Status labels in MCP SDK repositories

The SDK tier rules of the Model Context Protocol (MCP) require SDK repositories to label their issues in a common way. One group of labels records an issue's status. A maintainer picks one status label for each issue from a set of five, and every repository uses these exact names: `needs confirmation`, `needs repro`, `ready for work`, `good first issue` and `help wanted`.

Two of the five describe an open doubt about the issue. The label `needs confirmation` applies when it is unclear whether the issue is still relevant. The label `needs repro` applies when the report holds too little information for anyone to reproduce the problem. The first doubt concerns whether the issue still matters, and the second concerns whether the behavior can be made to happen again.

A third label, `ready for work`, says that the issue has enough information for someone to start on it.

The last two labels address potential contributors, and they address different ones. An issue marked `good first issue` is good for newcomers. An issue marked `help wanted` welcomes contributions from people who are already familiar with the codebase.

Status is one of three label groups in these repositories. The other two are type (`bug`, `enhancement` or `question`) and priority. Repositories that use GitHub's native issue types satisfy the type requirement without type labels. Labeling also feeds the tier metrics, because triage response time is measured from the creation of an issue to its first label.